Anthropic's article "Don't let infrastructure slow down your agent build" revisits advice from "Demystifying evals for AI agents," namely that 20 to 50 simple tasks drawn from real failures is a great start, and says it still holds. It adds that as models have improved, production agents and their test cases have become more complex. An expert can't write a strong test case without realistic data, which is often unavailable. The operations team has to label cases by hand, and because that competes with running the business, it gets postponed and the agent waits to be evaluated.